The label "notional USD" marks a calculated cost. On charts that carry it in Anthropic's "Optimizing for cost and intelligence" guide for Claude Platform, each request's token counts are priced at the stated per-token rates, and the chart shows the result. The amounts are not taken from invoices. For Claude Sonnet 5, for example, the stated rates are $2 USD per million input tokens and $10 USD per million output tokens.